**Am I right that we can measure whether Claude in CI/CD is paying off using data our tooling already produces?**

Yes. Anthropic's AI-native SDLC playbook (August 2026) gives its CI/CD integration and deployment play two indicators, and both come from existing systems. The leading indicator is the share of pipeline failures that get triaged without paging a human, taken from the CI/CD pipeline logs. It corresponds to the play's first step, in which a pipeline job calls `claude -p` to triage a failed build. The lagging indicator is the set of DevOps Research and Assessment (DORA) measures, which the playbook notes the CI system and deployment tooling already emit.